**Q: I'm new to selling and often don't know much about the people I'm meeting. What will the Common Room plugin look into for each person on my call?**

For every external attendee, the Common Room plugin's call-prep skill follows the plugin's contact-research skill. The research concentrates on four things: the person's role and influence in the buying process, their own activity, recent signals of their current priorities, and their Spark persona if one is available. Spark is one of the research sources, alongside RoomieAI, that the plugin's README names as part of Common Room's data. The findings appear in the Attendee Profiles part of the prep, with 3–4 bullets for each person.